A market researcher has built an automated helper that searches for information, reads the results, refines its query, searches again and revises a draft report. A single task can run through many such rounds, and she notices that cost and waiting time pile up with every step.

Anthropic names agentic search and tool use as a use case for prompt caching, which caches frequently used context between API calls. Its reasoning matches her situation: these scenarios involve multiple rounds of tool calls and iterative changes, and each step typically requires a new API call. Prompt caching is meant for cases where a large amount of context is sent once and then referred to repeatedly in later requests, so Anthropic recommends it to enhance performance in multi-step workflows like hers.